**Q:** We launch Claude Desktop on Windows from a scheduled task, and nobody chooses "run as administrator". Could the launch method still break our ssh.exe under `AppData\Local`?

**A:** Yes, it can. Claude Desktop can have administrator rights when a scheduled task starts it, and the same goes for a service or an SSH session that starts it. A per-user OpenSSH client, one named in `sshClientPath` with a path that starts with `%LOCALAPPDATA%\` (Claude Desktop 4.4212.0 or later), makes the connection only if the app runs without administrator rights. When the app has them, SSH remote session connections fail with the card "Ask your IT team to fix the configured SSH program". Select **View details** on that card and read the `Claude needs:` line, or the `ssh:` line if there is none.